**`CLAUDE_CODE_TRANSCRIPT_LOCAL_GC`**

`CLAUDE_CODE_TRANSCRIPT_LOCAL_GC` is a Claude Code environment variable that limits how large a session's transcript file grows. The transcript is the JSONL file, stored by default under `~/.claude/projects/`, where the conversation is saved. The variable covers two kinds of session: non-interactive runs started with `claude -p` and sessions run through the Agent SDK.